**Sales wants a short list: who can we never promise EFS to through our platform?**

Two groups are out of reach in the beta of Enterprise Frontier Safeguards (EFS) for customer traffic.

The first is customers who must be eligible but aren't. You can still carry their Claude requests, but those go through a separate workspace with EFS turned off. EFS covers every request in a workspace that has it on, so the two kinds of traffic need different workspaces.

The second is your customers' own customers. When a customer of yours serves Claude onward to its clients, those clients can't get EFS through you.